**For my approval dialog I just print `JSON.stringify(ctx.input)` and let a person click yes or no. Anything wrong with that?**

One gap remains. A `confirm` callback for the Anthropic TypeScript SDK's beta computer toolset (`computer_toolset_20260801`) should show the approver the tool and its input with every invisible character escaped. The model may be relaying screen content, and what the approver reads must be what runs. `JSON.stringify` leaves non-ASCII characters as they are, so it doesn't do that job, and you need to escape them yourself:

```ts
const escape = (ch: string) => `\\u{${ch.codePointAt(0)!.toString(16)}}`;
const shown = JSON.stringify(ctx.input, null, 2).replace(/[^\n -~]/gu, escape);
```

In this code, `ctx` is the `BetaComputerConfirmContext` that `confirm` receives. Display `ctx.member`, the tool's name, next to `shown` so that the person sees both the action and its exact input.